**Q: Do I have to write the infrastructure scripts myself so my customer can create their EFS bucket?**

No, the Claude Console supplies them, whichever way you registered the Enterprise Frontier Safeguards (EFS) bucket. If you're in the **Connect storage** dialog box, the step named **Create in AWS** or **Create in Google Cloud** shows what to give your customer. If you registered with the Admin API, go to the Console afterward and get the setup file and its commands for Amazon S3, or the Terraform file and commands for Google Cloud Storage. Your customer is the one who runs them.